The OpenTelemetry exporter variables are ignored by Claude Code when they appear in a repository's settings files, such as a committed `.claude/settings.json`. The exception is some values that turn telemetry off. Two places are meant for these variables: managed settings, when configuring an organization, and each person's own `~/.claude/settings.json`.